An organization planning to adopt Claude Fable 5.2 on Claude Platform should first check which data retention arrangement it is on. The model, whose Claude API ID is `claude-fable-5-2`, comes with a model-specific requirement of 30-day data retention. The arrangement affected by this requirement is legacy zero data retention (Legacy ZDR). An organization on it needs Anthropic's express authorization before Claude Fable 5.2 becomes available.